Shortening a handful of very long runs pulls a mean down further than a median. In Anthropic's Humanity's Last Exam measurements, that effect produced a 37% drop in average cost and a 43% drop in average time for one Claude Opus 5.5 agent on the Claude API, well beyond the gain on a typical question. The lead-and-helpers team barely moved: 3% or less in typical-question time, with no clear score difference. The prompt changes involved were a sentence stating that time matters and the elapsed-time clock.